The Google Slides export in Claude Slides places an editable copy of your deck in your Google Drive. It requires that you have connected Google Drive to Claude. To use it, open Share on the deck, choose Export, and pick Google Slides under Send to. The path starts from Share, not from Download.